Four questions face the person in charge of a company's use of Claude. Who gets access to the organization? Which actions are open to each member? How much is being spent? What becomes of the organization's data? Together these questions define the job of administering Claude, and they arise whether the team builds with the Claude API in a Claude Console organization or uses claude.ai in a Claude Enterprise organization.